**Does eager streaming cause malformed tool arguments?**

*Since we set `eager_input_streaming: true` we've had to handle invalid JSON in our client. My teammate wants it removed so the parameters stop breaking. Would that fix the cause?*

No, because the flag doesn't create the broken parameter. It turns off the Claude API's buffering of a tool's input so that fragments stream as they are generated. Under the buffered default, the server would have delivered that same malformed parameter as a single string value. Eager mode moves the failure to the client.

Decide based on what your client can handle. If it can validate input against the tool's schema and deal with invalid JSON, the flag is the recommended default for user-defined tools in streamed requests. A client with no way to handle invalid JSON should leave it off.